Testing several levels and then choosing one explicitly was Anthropic's advice, on December 21, 2026, for anyone who had been relying on the `high` default of Claude Sonnet 5.5. The setting in question is effort. A move to Claude Sonnet 5.6 changes what an unset value means: the new model launched with `medium` as its default. Thinking is a separate matter, because on Claude Sonnet 5.6 (`claude-sonnet-5-6`) it is always on.